`web/src/viz/renderers.tsx` in the copilot-kit-ag-ui quickstart maps tool calls to React components, and it cleans up tool arguments before mounting anything. It normalizes their structure and parses them through coercing zod schemas. The quickstart's design notes give the reason: CopilotKit's runtime delivers tool args in shapes that depend on its version, either a typed object, an object with every number stringified, or one whose nested arrays arrive as JSON strings. Blind-spreading `props.parameters` breaks silently when the wire format shifts.